Omar leads developer relations at a design-software company. His team's Claude plugin already points at the company's hosted server, so he crosses "list the server" off his to-do list, reasoning that the plugin covers it.

He should put the task back. A remote MCP server is worth submitting to Claude's Connectors Directory as a connector even when one of the author's own plugins refers to it. The connector listing is what gives Omar's organization the server's details, its authentication configuration and its dashboard. It also lets the team pair the connector with the plugin.

To do it, Omar opens the developer portal at claude.ai/directory/manage, selects **Submit new**, chooses **MCP connector** and supplies the server's `https://` URL. The usual connector requirements apply to this submission, including tool annotations and OAuth 2.0 if the tools act on a user's account.